A number like `104892101234567890123` identifies a Google service account in the `sub` claim of its Google-signed identity token. The value is opaque, with no stable prefix to match against. That property explains a warning in Anthropic's Workload Identity Federation (WIF) for the Claude API: arbitrary service accounts, from any Google Cloud project at all, could end up holding a federated Anthropic token if the federation rule matches subjects by prefix. The setting that creates this exposure is a `subject_prefix` whose value finishes with `*`.